**Q: Newbie question. I want Claude to know how many seconds a task has used so far. Should that text come from the user role or the system role?**

On Claude Platform the preferred carrier is a mid-conversation system message, meaning a system message added as a new message partway through the conversation, placed after the newest user message. That option depends on the model, so confirm that your target model accepts mid-conversation system messages before building on it. If it doesn't, use the in-message form: write the elapsed time at the end of the newest user message. With either form, show the time against any limit that you have set, and leave earlier clock readings as they were sent so that the cached prefix still matches.